Knowing exactly which engine produced a citation is possible when the formatted output states its own origin. Four fields serve this purpose, named `formatter`, `styleUsed`, `requestId` and `warnings`, and together they form a provenance metadata block. Such a block accompanies every formatted response from Scholar Sidekick, the MCP plugin for scholarly references in the Claude marketplace.